An Owner has set an allowlist of Git repositories for a Claude Team or Enterprise organization, yet members can still upload plugin files and still see plugins from Anthropic's sources in claude.ai. Both are expected, since the allowlist and blocklist skip those two cases. Stopping uploads means switching off a **Policy** setting, named **User-created skills** or **Members can create plugins** depending on layout, which takes every other plugin option out of members' **Add** menu too. Taking out an Anthropic-built marketplace is done with **Remove from organization** under **Marketplaces** in **Organization settings**.